**Abandoning a Claude Code goal partway**

Suppose you gave Claude Code a completion condition, such as passing every test in `test/auth`, and your plans changed while Claude was still working toward it. You can drop that goal without waiting for it to be met or judged impossible. The output tells you what happened: `Goal cleared:` plus the condition means a goal was removed, and `No goal set` means there was none to remove. The command that does this is `/goal` with the `clear` argument:

```text
/goal clear
```